**Must every Skill be listed on the agent itself?**

*I'm fairly new to Managed Agents. A colleague insists that the `skills` array on the agent is the only door in, yet our Skills get edited through pull requests on GitHub.*

Your colleague is describing one of two options. Managed Agents on Claude Platform accepts Agent Skills either attached in the agent's `skills` array or loaded from a GitHub repository that is mounted on the session. Since your Skills (each with its required `SKILL.md` file) are kept on GitHub, you can mount that repository on the session and load them from it.

Notice where each option attaches: the array belongs to the agent, while the repository is mounted on the session.